**Q: I came across something called reg-monitor in Anthropic's legal repo on GitHub. What does it actually do?**

Reg Monitor (`reg-monitor`) is a Claude Managed Agent template in Anthropic's claude-for-legal repository. It does four things in order. It checks regulatory feeds on a schedule. It filters what it finds by the deploying team's materiality threshold, which is the team's own setting for how important a change must be to get attention. For items in the always-material category, it runs a quick gap check against the team's policy library. Then it writes a digest. Like the other managed-agent templates in the repository, it is a cookbook rather than a product, a starting point that a team has to adapt to its own systems before it will work.